A minute after deploying a new permission to her library's reservation service, Carmen tries the Claude connector and sees that the sign-in flow still uses the old list. She has already confirmed in a browser that her MCP server serves the updated JSON, and she is about to roll the release back.

No rollback is needed, because she is seeing Claude's discovery cache. Claude caches two documents: the MCP server's protected resource metadata, which names the endpoint and its authorization server, and the authorization-server metadata that it points to. The cache is global, keyed by URL, with a staleness window of about five minutes by default.

After changing `scopes_supported` or any other discovery field, Carmen should allow about five minutes before Claude uses the new values, then authorize again. The first authorization that successfully re-runs discovery after the window has elapsed picks up the change.